**Q: I've got a spare desktop at home that never shuts off. I'd love to leave Claude Code running on it and steer it from my phone. Do I need to set up a self-hosted environment for that?**

No, Remote Control is the feature for that. It lets you run Claude Code on your own always-on machine and drive it from other devices, and it is also available on Pro, Max, and Ultra plans.

Self-hosted environments solve a different problem: they execute an organization's Claude Code cloud sessions (sessions that run away from the developer's machine) on infrastructure the organization operates. They are in public beta for Team and Enterprise plans only. A team that runs Claude Code only on developers' own machines has nothing to configure for self-hosted environments.